**When a Claude Code conversation can grow past 200K despite disabling 1M context**

A session can exceed 200K even with `CLAUDE_CODE_DISABLE_1M_CONTEXT=1` set, if nothing triggers compaction at or below that size. Someone who wants the model's whole window can simply unset that variable. Someone who wants the cap makes auto-compaction fire at 200K, either with `CLAUDE_CODE_AUTO_COMPACT_WINDOW=200000` or with `autoCompactWindow` set to `200000` in settings. Claude Code signals the situation with a warning that starts:

```text
CLAUDE_CODE_DISABLE_1M_CONTEXT is set, but the 200K limit isn't enforced for <model>
```